Suppose a digital product manager at a travel company has goals written in plain English and no wish to translate them into hundreds of rules before seeing whether they work. Netomi's Cortex takes goals in that form. Cortex is the Claude-powered interface in ADX Studio, Netomi's product for adapting a whole website to each customer. The work runs in order. First, the team describes its business objectives in natural language. Claude then reasons through those objectives against the brand's products, policies and competing priorities. After that, the team can simulate how the experience would unfold for customers in different circumstances, and this happens before anything goes live. The manager would therefore see the effect of the stated objectives ahead of any real visitor.